RFC 7523 JWT bearer requests are how Claude Managed Agents workload authorization grants (beta, by request) reach a token endpoint. The grant, a short-lived JWT, travels in `assertion`, with no client ID or secret. The OAuth authorization server must accept such requests without client authentication and let you inspect the JWT's header and claims. Line breaks below are for readability:

```http
POST /token HTTP/1.1
Host: auth.example.com
Content-Type: application/x-www-form-urlencoded

grant_type=urn%3Aietf%3Aparams%3Aoauth%3Agrant-type%3Ajwt-bearer
&assertion=eyJhbGciOiJFUzI1NiIs...
&resource=https%3A%2F%2Fmcp.example.com%2Fmcp
&scope=tickets%3Aread
```